**Is the Claude Android app only good for quick questions, or can it handle real work problems?**

Anthropic says it can handle more than quick questions. Among the features it listed for the Claude Android app on July 16, 2024 was advanced reasoning, which it described as Claude helping you tackle complex problems. Anthropic gave two examples: analyzing contracts while traveling, and conducting market research to prepare for a meeting. The launch also gave Android users access to Claude 3.5 Sonnet, which Anthropic then called its most powerful model.